# Code review: a cleanup script for service accounts

A teammate submitted this shell step, which archives a service account through the Claude API's beta Archive Service Account endpoint:

```bash
curl https://api.anthropic.com/v1/organizations/service_accounts/$ACCOUNT_NAME/archive \
    -X POST \
    -H "Authorization: Bearer $ADMIN_API_KEY"
```

**Comment 1: wrong identifier.** The route is `/v1/organizations/service_accounts/{service_account_id}/archive`, and `service_account_id` is the account's ID string, such as `svac_01SDCCSbTxrXDpWc1phhtcfK`. A name like `ci-deploy-bot` does not belong in that position.

**Comment 2: wrong credential.** The Bearer value has to be an OAuth access token scoped `org:admin`. Admin API keys are not accepted by this endpoint.

**Comment 3: headers.** Leaving out `anthropic-version` is allowed, because that string header is optional, as is `anthropic-beta` (an array of AnthropicBeta values). Anthropic's example does send the version, and it marks the empty body with `Content-Length: 0`, so I suggest matching it.

**Comment 4: error reporting.** Please log the response body on failure. The codes `api_key_requester_unconfirmed` and `sandbox_egress_restricted` both arrive with HTTP 403 in `error.details.error_code`, on top of the general HTTP errors that any method can return.

**Comment 5: reruns.** The script needs no check for an account that was archived earlier. The call is idempotent and hands back the account with its first `archived_at` value.

Suggested version, with the OAuth token stored in `$ANTHROPIC_API_KEY`:

```bash
curl https://api.anthropic.com/v1/organizations/service_accounts/$SERVICE_ACCOUNT_ID/archive \
    -X POST \
    -H 'Content-Length: 0' \
    -H 'anthropic-version: 2026-10-21' \
    -H "Authorization: Bearer $ANTHROPIC_API_KEY"
```